**Design note: who can open a Claude Tag artifact**

Each Slack thread in Claude Tag runs in its own sandbox. A session can publish an artifact, which is a web page hosted on claude.ai whose link is posted in the thread. The page outlives the session's workspace: it remains available after the sandbox is released.

**Base audience.** Access follows the source Slack channel. Anyone who can access that channel can open the page, so an artifact from a public channel is visible to everyone in the workspace.

**Widening the audience.** Channel members who have a Claude account in your organization can share the page with other people in the organization, or with the entire organization. An Owner can remove the organization-wide option by turning off the **Organization-wide sharing** toggle in **Organization settings > Artifacts**. That toggle has a limit. A member can still share the page with another channel that both they and Claude belong to, and public channels count.

**People outside the audience.** Holding the link isn't enough. A person with neither channel access nor a share can't see the page. If they're signed in to your organization, they can select **Request access**. The decision goes to the source channel: a member with a Claude account in your organization approves or declines it under the page's **Share** button.

**Contrast with Claude Code.** Artifacts published from your own Claude Code sessions use a different model. They belong to you, you decide who can open them, and the sharing options available depend on your plan and your organization's settings. For a Claude Tag artifact, the starting point is channel access instead.